**Two requests, two payers, one cost report**

Take a pair of requests made for one customer of an app on Linked billing, a beta feature of Claude Platform OAuth. The app's organization pays for the first and the customer pays for the second. In cost data from the Usage and Cost Analytics API, each request contributes its list price to one field. A second field receives the organization's cost for the first request, measured like **Your spend** in the Console, and zero for the other. The list-price field is `list_amount`, and the payer-dependent one is `amount`.